The `cmek_preserve` event doubles as a key-movement record for Claude Platform organizations that use a customer-managed encryption key (CMEK). When Anthropic preserves content past standard retention, it re-encrypts that content outside the customer-managed key, which lets the investigation continue independently of the key. The move is limited to the preserved content. All other retained content remains under the customer's key. Access Transparency delivers the event on the Compliance API Activity Feed.